Of the two APIs that carry Claude's multilingual support (working with text in many languages), the Messages API has the wider reach: all seven supported platforms list it. Those are the Claude API, Claude Platform on AWS, Amazon Bedrock, Amazon Bedrock (bedrock-runtime), both the Anthropic managed and Google managed offerings of Claude Models on Google Cloud, and Microsoft Foundry. Managed Agents is listed on just three: the Claude API, Claude Platform on AWS, and Claude Models on Google Cloud (Anthropic managed).